**A 429 while reporting tool output**

The tool has completed, and the attempt to deliver its output comes back with status 429. The call is still waiting for a result, so the right move is another attempt with that result. A 5xx response or a network error calls for the same treatment. Should a result end up being delivered twice, the duplicate changes nothing about the call. This is the resend rule for tool results in Claude Managed Agents (beta) when async tools, the setting that lets the agent continue during open calls, are enabled.